**A teammate told me to configure `feedbackDrafts` in Claude Code so Claude writes up feedback for me. Is that still a working setting?**

That advice is out of date. The Claude Code setting `feedbackDrafts` was removed on December 7, 2026, and the feature it belonged to, Claude-drafted feedback, was removed at the same time.

Take care not to confuse it with `feedbackSurveyRate`, a separate setting with a similar name that is still available. That key sets the probability, from `0` to `1`, that Claude Code's session quality survey appears when a session is eligible for it. It controls the survey's frequency and doesn't bring back drafted feedback.